**Q: Somebody mentioned session budgets and loading skills straight from GitHub. Which version of the Anthropic Python SDK brought those in?**

Both came in version 0.121.0 of the Anthropic Python SDK, released on 2026-08-07. That release added support for four things at once: session budgets, the advisor tool, pinned inference location and auto-loading of skills from GitHub. It also added the `mid-conversation-tool-changes-2026-07-01` beta. The advisor tool had an earlier appearance too, since version 0.93.0 added a beta advisor tool on 2026-04-09. When you set a budget in Claude Managed Agents, write the amount in cents: "500" means $5.